# How to block Claude on phones and tablets for a whole organization

On Claude's Team and Enterprise plans, the Mobile app restriction setting can keep every member's work account out of Claude Mobile apps and mobile browsers.

1. **Tell people first.** Claude doesn't notify users ahead of a restriction.
2. Open Organization settings > Capabilities > Claude mobile apps.
3. Pick an option under Mobile app restriction.
4. Confirm the change if you are adding a restriction or making one stricter.
5. Allow up to 15 minutes for it to take effect.

Owners are included in the restriction. An owner who gets blocked can still change the setting from a computer.

**What members see.** A blocked app shows "Not available in this app" in place of the chat, and a mobile browser shows "Not available in a mobile browser". Claude Duet may use different wording. Users remain signed in. They can log out, or switch to a personal account or another organization.

**What can keep running.** Anything already open may outlast the 15 minutes:

- Voice calls continue until they end, for up to about an hour.
- Claude Code and Cowork screens can keep updating. Most stop within an hour, but an open Claude Code session has no time limit on some older app versions.
- An open browser tab may keep showing its content for a while.
- Files and images already on screen may still open on older Claude for iOS versions.

**Checking the record (Enterprise plans).** The audit logs record the change with the events `org_public_mobile_apps_enabled`, `org_public_mobile_apps_disabled`, `org_managed_mobile_apps_enabled` and `org_managed_mobile_apps_disabled`. The Compliance API records it as `claude_organization_settings_updated`. Individual blocked attempts aren't logged.